**Beta or not: release status of Claude Platform features, December 16–17, 2026**

Several features announced across these two days differ in status and in who can use them. This reference sorts them by the need each one meets.

**Offering Enterprise Frontier Safeguards (EFS) to customers: beta.** Since December 17, 2026, approved companies can offer EFS to their own eligible customers. Two conditions apply: the company must be approved, and the customer must be eligible.

**Letting users log in with a Claude account: beta.** Signing in with Claude allows users to sign up or sign in from your connector, app, or website. No access request is needed to create the app in the Claude Console. Testing allows up to 10 test users, after which you publish the app for review.

**Splitting usage and cost by tag: beta.** For eligible Claude Enterprise organizations, the Usage and Cost Analytics API reports by tag, such as a cost code, across projects and across the chats and sessions that sit outside projects.

**Calling the Claude API from Rust: public beta.** The Rust SDK installs with `cargo add anthropic`. Minor releases may break code until version 1.0.

**Exporting telemetry: out of beta.** OpenTelemetry export left beta on December 16, and the telemetry destinations API works without the `telemetry-destinations-2026-08-11` header.

A team planning a launch can read the list by gate: EFS depends on approval, tag reporting on eligibility, and a sign-in app on review at publication.